Organizations that handle protected health information (PHI) can use Claude in Microsoft Foundry as an eligible service, provided they meet the requirements, through an arrangement called HIPAA readiness. A second arrangement concerns data retention: eligible customers may ask for it, and Anthropic must approve the request. That one is Legacy zero data retention, abbreviated Legacy ZDR.